A solo developer hosts an MCP server for an online shop on serverless functions that remember nothing between calls. He wants agents to hear about new orders, but he can't keep connections open or track who is subscribed.

The poll delivery mode of MCP Events, the Model Context Protocol's Beta extension for upstream events, fits because the server holds no per-client state. The client carries its own position, called a cursor, and asks at the interval the server recommends:

```
Client: events/poll {name, arguments, cursor: null}
Server: {events: [], cursor, nextPollMs}
        (client waits nextPollMs)
Client: events/poll {name, arguments, cursor}
Server: {events: [occurrence], cursor, nextPollMs}
```

The first call sends a `null` cursor, meaning "start from now". Each later call sends the cursor from the previous response, after waiting `nextPollMs`. Poll suits stateless and serverless servers and simple clients, so he lists it among the order event type's `delivery` modes.